**Reading a compartment ID through the API**

*I'm scripting updates to our AWS KMS key policy for Claude CMEK. Clicking through the Console for each workspace's compartment ID is tedious. Is it exposed programmatically?*

Yes. Anthropic's Get Workspace endpoint returns a Claude workspace's compartment ID in the `compartment_id` field. It's the same value that the Claude Console shows as **Compartment ID** under **Encryption key** on the Data retention page.

The compartment ID is what the key policy uses to name an allowed workspace when a customer-managed encryption key (CMEK) in AWS KMS is limited to specific workspaces. Have your script read `compartment_id` for each workspace that uses the key, then place those values in the array for `kms:EncryptionContext:anthropic:compartment_uuid` in the policy.